**Is there a way to see how much each Claude project in our org gets used, programmatically?**

Yes. The Claude API has an endpoint named Get Chat Project Usage, which belongs to the beta organization analytics API. You call it with `GET https://api.anthropic.com/v1/organizations/analytics/apps/chat/projects`, and it returns activity metrics for every project in your organization, sorted by project ID and paginated with a cursor.

Two conditions apply before it works for you. Your organization has to be on a Claude Enterprise plan, and the API key you send needs the `read:analytics` scope. Once both are in place, you can ask for one day with the `date` query parameter, or for a range with `starting_date` and `ending_date`. Dates can go back no earlier than 2026-01-01.